**Q: Our pilot group for agentic coding is formed. What should they actually spend their time on?**

Anthropic's article "How to scale agentic coding across your engineering organization" suggests five practical pilot activities:

- Create custom slash commands for common tasks such as database migrations or feature scaffolding.
- Build CLAUDE.md files, which capture coding standards and project-specific context.
- Identify repetitive workflows worth automating, such as boilerplate generation, test creation and dependency updates.
- Set up a dedicated channel for troubleshooting and knowledge sharing.
- Develop wrapper scripts for third-party tool authentication.

The article says this direct experience helps identify which customizations provide value and how well the tool integrates with your existing systems.